**Quieting unprompted replies across a whole channel in Claude Tag**

If Claude is replying to messages in a channel where nobody mentioned it, and you want that to stop channel-wide, a command won't do it. Muting applies to individual threads only, and posting `@Claude !mute` outside a thread just returns a hint that muting works per thread. The control that covers the full channel in Claude Tag is a setting: change **How Claude participates** to **Only when @-mentioned**.